Long bedtime stories are the selling point of a PHP app for parents, but each story shows up only once Claude has finished all of it. The developer would like the code to receive the response in pieces while it is being produced.

The Anthropic PHP SDK supports streaming over Server-Sent Events (SSE). Swapping `create` for `createStream`, with the same `maxTokens`, `messages` and `model` arguments, returns a stream that a `foreach` loop reads event by event:

```php
$client = new Client();

$stream = $client->messages->createStream(
    maxTokens: 1024,
    messages: [['role' => 'user', 'content' => 'Tell a story about a sleepy fox']],
    model: Model::CLAUDE_OPUS_5_6,
);

foreach ($stream as $event) {
    echo $event->type . PHP_EOL;
}
```

This loop prints each event's type. One condition applies: the underlying HTTP client has to hand back the response body incrementally for streaming to work.